**When the loop variable isn't a model**

Naming a variable `$model` doesn't make it one. A developer using the Claude API PHP SDK who loops straight over a list result and expects models gets pages instead, because a list call returns a page object and direct iteration over a page yields pages.

```php
// Yields pages, despite the variable name
foreach ($client->models->list() as $model) { /* ... */ }

// Yields models
foreach ($client->models->list()->pagingEachItem() as $model) {
    echo $model->id, "\n";
}
```

The fix is the extra `pagingEachItem()` call, or `getItems()` when one page's contents are enough.